**Q: Quick way to tell how far our agent is from production-ready?**

Anthropic's article "Don't let infrastructure slow down your agent build" suggests asking:

- Can the agent read realistic data without touching prod, and can it retrieve production data?
- Are a test case's inputs identical when run twice, a week apart?
- Does switching from eval to production require changing the agent?
- Can someone other than the author start a full eval run?
- Is there an approved place to deploy, with its network policy reviewed?
- For last week's failed case, can you open the transcript and name the agent version?
- Do experts know how many test cases to write, in what format, and by when?
- Are security and compliance requirements in writing?
- How much agent traffic can each live system handle?